An operations director notices that each employee gets good results from an AI agent alone, yet she can't see how a whole department would use agents together with sign-offs. Notion product manager Eric Liu, discussing Notion's work with Claude Managed Agents, argues that the challenge of deploying agents at scale is really about collaboration. Agents currently feel one-to-one, he says: one person and an agent in an interface, while a team needs approval processes. Liu sees this as fundamentally the same problem Notion solved before with human collaboration, now extended to agents and humans together. He names three patterns that turn out to be critical in both settings: suggested edits, version history and shared knowledge bases. The director can check whether her team's tools offer those for agent work.